Marketed status does not mean a clean history, as four entries in one public reference table show. A post-marketing immunogenicity and retinal-vasculitis signal is recorded for the single-chain Fv brolucizumab, and a label warning for anaphylaxis for the engineered Kunitz domain ecallantide. A suspension of some years after a safety trial belongs to aprotinin, while a later commercial discontinuation belongs to desirudin, hirudin variant 1. The table is the developability reference panel in Binder Gauntlet's `backtests.md`, which draws these statuses from labels and company statements and says they were not re-verified.